A hobbyist programmer wants to watch an AI model operate a desktop computer, but she would rather not build the environment from nothing. The Anthropic Computer Use Demo, in the `computer-use-demo` folder of the GitHub repository anthropics/claude-quickstarts, helps developers get started with computer use, meaning Claude controlling a desktop through tools. It provides four reference implementations: build files for a Docker container with all necessary dependencies, a computer use agent loop that reaches Claude through the Claude API, Bedrock or Vertex, Anthropic-defined computer use tools, and a streamlit app for interacting with the agent loop. With a Claude API key, she starts the container like this:

```bash
export ANTHROPIC_API_KEY=%your_api_key%
docker run \
    -e ANTHROPIC_API_KEY=$ANTHROPIC_API_KEY \
    -v $HOME/.anthropic:/home/computeruse/.anthropic \
    -p 5900:5900 \
    -p 8501:8501 \
    -p 6080:6080 \
    -p 8080:8080 \
    -it ghcr.io/anthropics/anthropic-quickstarts:computer-use-demo-latest
```